**Example explanations after `</ideal_output>`**

An example explanation is a brief statement of why an example in a Claude prompt is good, placed after the closing `</ideal_output>` tag that wraps the sample response. It makes the example more effective, because it helps Claude understand why that output is considered ideal as well as what to produce.

```
<ideal_output>
[Your example output here]
</ideal_output>

This example meal plan is well-structured, provides detailed information on food choices and quantities, and aligns with the athlete's goals and restrictions.
```